**Q: I wrote down the ideal sequence of tool calls for each task, and my grader checks that the Claude agent follows it exactly. That seems like the rigorous way to do it, right?**

It measures the wrong thing. An eval grader, the code or judge that scores each output, should grade outcomes rather than paths. If it demands an exact tool-call sequence, a particular phrasing or a specific intermediate step, it fails any model that solved the task by a different valid route.

Ask of your grader whether it rewards reaching the right answer or taking your route to it. Then rewrite it to check two things: that the answer is correct, and that it is appropriately grounded. Leave the trajectory, the series of steps the agent takes along the way, unprescribed.